`/build-zoom-bot`, a slash workflow in the partner-built Zoom plugin for Claude, flags an ordering problem as one of its three common mistakes: "Designing the bot before defining join authority and auth model." By the skill's account, a Zoom bot's join authority and auth model should be defined first, with the design of the bot following. Meeting join strategy is also one of the five areas that the skill covers.